Idea Generation, a use named in the marketplace listing of the Equity Research plugin for Claude, is shown with a single example prompt: "Screen for high-conviction investment ideas in the enterprise software sector". The prompt frames the task as a screen, limits it to one sector, enterprise software, and asks specifically for investment ideas that are high-conviction.